The keys of `url_sources`, the parameter that limits URL origins for the Claude API's web fetch tool, accept different values. `user_input` takes a `type` of `"all"` or `"none"` and nothing else. `client_tool_results` and `server_tool_results` take those two plus an `"only"` or `"except"` filter that names tools. The names in a `server_tool_results` filter are `web_search` or `web_fetch`, and the named tool must be in the request's `tools` array.

```json
{
  "url_sources": {
    "user_input": { "type": "all" },
    "server_tool_results": {
      "type": "only",
      "tools": [{ "type": "tool_reference", "name": "web_search" }]
    }
  }
}
```